How a run split its work, and what each worker was first told, can be learned without spending a turn of the agent. In the Claude Managed Agents beta, a dynamic workflow (the plan an agent writes for a run) leaves readable traces. The phases come from `workflow_run.created`. The opening input of each thread appears on that thread's stream. Where the workflow defined a thread's agent, the prompt is in that agent's `system`. None of these reads is a paid turn.